**Q: I only save what the user types in my history list, since Claude wrote the replies itself. Good enough?**

Save both sides. The Claude API is stateless, so its earlier replies are part of the history that you send. With the Anthropic Python SDK, each turn adds two entries, one before the call and one after:

```python
messages.append({"role": "user", "content": user_message})
response = client.messages.create(
    model="claude-opus-5-6",
    max_tokens=16000,
    messages=messages,
)
assistant_message = next(
    (b.text for b in response.content if b.type == "text"), ""
)
messages.append({"role": "assistant", "content": assistant_message})
```

With both entries kept, Claude Opus 5.6 can answer "What's my name?" from an earlier "My name is Alice." Leaving out the assistant entries also changes the structure, because consecutive `user` messages are combined into a single turn.